So that a reader knows exactly how far to trust figures drawn from an old export, a report can state four things: the date the export last refreshed, how many days ago that was, that the figures are as of that date, and that someone should check whether the scheduled job is still running. An invented case of an inspection export nineteen days out of date demonstrates this in `absent-is-not-zero.md`, the shared guidance file of Anthropic's Claude for Manufacturing plugin.